Starting a Claude Managed Agents (beta) session with a personal key scoped to one workspace attributes its usage to you as a member, and so does starting it in the Claude Console. That attribution is visible in the usage report of the legacy Usage and Cost API, which can be grouped by either of two account fields. One is `service_account_id`. The other, which holds the ID of the member who started the session, is `account_id`.